**A server that works in the terminal but not in the app**

Amara, a bioinformatics researcher, reaches her analysis server through an intermediate machine every day from her terminal. In Claude Desktop, the same server produces a card saying "Claude's built-in SSH can't connect through a jump host (ProxyJump)".

Claude Desktop can make an SSH remote session's connection with its built-in client or with the device's OpenSSH client. Her card is a "Host needs the OpenSSH client" error: the built-in client made the connection, but this host needs the device's OpenSSH client.

The card states the cause. Other examples are:

```text
<host> needs a jump host, which Claude can't use here
Claude can't check <host>'s key here
```

If the card's title names a step, such as asking an admin to change `sshTransport` or asking IT to install OpenSSH, Amara follows that step.